Lena's terminal tool highlights "Approve" on every request and accepts `y` as a shortcut. A colleague was typing when a prompt appeared, and his Enter key approved it unread.

The TypeScript Agent SDK marks the requests where that must not happen. From v0.3.268, the `canUseTool` permission callback can receive the boolean option `defaultToNo`. When it is `true`, a single stray keystroke must not approve the request. The app opens its prompt on the decline option, doesn't pre-select approve, and offers no one-key approve shortcut. Since the callback replaces the interactive prompt, Lena's interface has to follow these rules itself.

```typescript
import type { CanUseTool } from "@anthropic-ai/claude-agent-sdk";

// menu is the app's own prompt
const canUseTool: CanUseTool = async (toolName, input, { defaultToNo }) => {
  const ok = await menu(toolName, input, {
    focus: defaultToNo ? "decline" : "approve",
    approveShortcut: !defaultToNo
  });
  return ok
    ? { behavior: "allow" }
    : { behavior: "deny", message: "Declined." };
};
```